Adding a tool to Claude, as taught in the Claude with Amazon Bedrock course, is a five-step process:

1. Write the tool function, the plain function that does the work.
2. Create a JSON schema specification that describes the function.
3. Call Claude with that schema.
4. Run the tool when Claude requests it.
5. Provide the results back to Claude.

Claude then has the tool's output available for its response to the user.